**`unauthorized_client` for some refreshes, `invalid_grant` for others**

*We touched the operator account on our Linked billing app yesterday, and the refresh job now logs two different errors. What separates them?*

The state of each token does. In Linked billing (beta), the operator service account is the one account that can bill your linked customers. After you change or archive it, `auth.claude.com` refuses every refresh of a working token with `unauthorized_client`.

Tokens that were already revoked or expired behave differently:

- After a change of service account, they get `invalid_grant`.
- After an archive, they can get either `invalid_grant` or `unauthorized_client`.

So after an archive, `unauthorized_client` alone doesn't tell you whether a token was still working beforehand.